**I run paid campaigns and I believe the Similarweb plugin for Claude has something for ad spend. Does it, and is there anything for segments too?**

It does, on both counts. The Similarweb plugin's Claude marketplace listing includes two tools named for advertising, `get-websites-ppc-spend` and `get-website-analysis-ad-networks-agg`. The first name refers to PPC (pay-per-click) spend and the second to ad networks. Two further tools are named for segments: `get-segments-traffic-and-engagement` and `get-segments-traffic-sources`. These segment tool names mirror two of the plugin's website tools, `get-websites-traffic-and-engagement` and `get-websites-traffic-sources`, with "segments" in place of "websites".